**Telling how a person authenticated to Claude**

An app using the sign-in with Claude beta can distinguish two groups of login methods. Someone who used Google, Apple, Microsoft, or single sign-on is reported as `fed`. Someone who used an emailed sign-in link, sign-in code, or organization invite link is reported as `otp`. The value is the single entry of the `amr` array in the sign-in's ID token, and other methods leave that claim out. A Microsoft login, for example, produces:

```json
{ "amr": ["fed"] }
```